**Do the effort restrictions on skipping thinking vary by cloud? We split traffic between Bedrock and Google Cloud and use Opus 5, Haiku 5.5 and Sonnet 5.5.**

They don't vary. All three of those models turn off thinking only at `high` effort or lower, and the rule is identical on the Claude API, Amazon Bedrock, Claude Platform on AWS, Claude Models on Google Cloud and Microsoft Foundry. What differs is the `thinking.type` value per model on the Messages API:

- Claude Opus 5: `"disabled"`
- Claude Haiku 5.5: `"disabled"`
- Claude Sonnet 5.5: `"between_tools"`

With `"disabled"`, Claude doesn't think at any point in the turn. With `"between_tools"`, Claude Sonnet 5.5 skips up-front thinking, but progress updates still arrive as thinking blocks. Your routing logic should therefore pick the value by model rather than by cloud.